The dependency register at a logistics-packaging firm has two columns that a developer can't fill in for a planned pallet-labeling assistant on Claude Platform: "release stage" and "governing terms" for the Anthropic safeguards program that the team wants to join.

For Enterprise Frontier Safeguards (EFS), the release stage is beta. It is available under the company's agreement with Anthropic, such as these:

- the Internal use only terms
- the Commercial Terms of Service, at https://www.anthropic.com/legal/commercial-terms
- the Service Specific Terms, at https://www.anthropic.com/legal/service-specific-terms

These are examples of what the agreement can include, so the entry should point to the firm's own agreement. The register can also note that only companies Anthropic approves can turn EFS on, and that on Claude Platform the application goes through the Verification Portal.